**What the Claude Compliance API keeps about an organization parent search**

An organization parent search leaves an entry in the feed at `GET /v1/compliance/activities`, but the entry has no field for a search term or for results. It holds the `actor`, plus the optional `type`, `id`, `created_at`, `organization_id` and `organization_uuid`, and nothing specific to the search itself. The Claude Compliance API calls this object `OrgParentSearchPerformed` and gives it the type `org_parent_search_performed`.